An associate at a small advisory boutique has the firm's slide template open in one window and a spreadsheet of market figures in another, and she wants the numbers moved onto the slides. Anthropic's anthropics/financial-services GitHub repository has a skill for this job: pitch-deck, part of the pitch-agent plugin, at `plugins/agent-plugins/pitch-agent/skills/pitch-deck/SKILL.md`. It populates investment banking pitch deck templates with data from source files.

The skill applies when a user provides a PowerPoint template to fill in, has Excel or CSV source data to put into slides, mentions populating or filling a pitch deck template, or needs data transferred into existing slide layouts. Her request fits because the layout already exists. If she had no template and wanted a presentation designed from nothing, pitch-deck would be the wrong tool, since its description says it is "Not for creating presentations from scratch."